**Briefing: sampling limits of Anthropic's May 2026 Claude Cowork usage study**

Claude Cowork brings Claude Code's agentic capabilities to the chat interface. Anthropic's report "How people are using Claude Cowork" covered 1.2 million sampled sessions from more than 600,000 organizations, and it stated three limits on how that sample was drawn.

**Collection rate.** The sample was rate-capped, meaning that it took a fixed maximum number of sessions per hour instead of a fixed percentage of traffic. The session and organization counts therefore do not reflect total Cowork usage or growth. Busier hours of the day are also somewhat underrepresented relative to quieter hours.

**Time window.** Anthropic chose three recent complete weeks, May 11–31, 2026, over a longer span. Category shares had shifted around May 11, and the shift was consistent with a change in Anthropic's labeling pipeline rather than in user behavior. According to Anthropic, the reported shares were computed entirely after the change and are correct under either explanation.

**Who and what was covered.** The sample covered use among external organizations, not individuals. Even so, it included some personal, non-work use. Personal assistance, hobbies, and companionship-style conversations together accounted for roughly 5% of sessions, so Anthropic said that the sample does not purely represent workplace activity.

Every number in the report is a share of sampled sessions and not an absolute volume.